**Q: Staff keep asking to query our inventory system while chatting in claude.ai. Its MCP server lives only on the corporate network. Which feature handles that?**

Use an MCP tunnel, a Claude Enterprise feature. MCP stands for Model Context Protocol, and the tunnel lets you register a private MCP server in claude.ai as a custom connector that your organization's members can use. Their requests get to the server by way of a tunnel stack, a few containers that your infrastructure team runs inside your own network.

There are prerequisites. Your organization must be on the Claude Enterprise plan, Anthropic has to enable tunnels for it after you ask your account team, and certain compliance configurations make tunnels unavailable.